**Q: One helper function builds all my Claude request params, always including `fallbacks`. Regular calls work. Batch submissions don't. Related?**

The shared helper is sending something that batches don't accept. Anthropic's Batches API rejects the server-side `fallbacks` parameter, which is the beta option that tells the API to re-run a refused request on another model within the same call. A setting like this one is valid in `client.beta.messages.create(...)` in the Python SDK but cannot go into a batch request:

```python
fallbacks=[{"model": "claude-opus-4-8"}]
```

Have the helper leave `fallbacks` out whenever it builds requests for the Batches API, and keep it for your direct `claude-fable-5-2` calls. Since fallbacks are opt-in, a request sent without them simply stops when it is refused, so plan for refusals in your batch processing.